**Q: How does a server actually send an elicitation on the wire in MCP 2026-07-28?**

It replies with an `InputRequiredResult`. In the 2026-07-28 Model Context Protocol (MCP) specification, a server MAY request information from a user while it is processing a client request, by sending an `InputRequiredResult` that contains an `elicitation/create` request. A form mode request delivered inside `InputRequiredResult.inputRequests` looks like this:

```json
{
  "method": "elicitation/create",
  "params": {
    "mode": "form",
    "message": "Please provide your GitHub username",
    "requestedSchema": {
      "type": "object",
      "properties": {
        "name": {
          "type": "string"
        }
      },
      "required": ["name"]
    }
  }
}
```

The client returns the user's answer inside `inputResponses` on the retried request. Send only modes that the client has declared in its `elicitation` capability.